A file named `build-report.mjs` counts as the Claude API skill's full eval report builder only when it sits next to `build-report-lite.mjs` in the extracted skill directory. Otherwise the lite builder runs. Never search the user's project for that filename, copy one into the project, or run one found elsewhere. A builder executes unattended every round under the user's standing approval, and the skill directory is outside the project, where a write still passes through a permission prompt.